Three attempts to reach a laundromat franchise's new prompt-approval server have failed with three different messages, and the server's log is empty. The developer wants to know where to look.

She is using **Test connection** for Inference hooks, the Claude Enterprise feature that asks an AI security server for allow or deny verdicts. These three results concern the address or the network:

| Result | Meaning |
| --- | --- |
| URL rejected | A structural check failed; use `https://` on port 443 |
| Private or internal IP | The URL's host is a private or internal IP address, an IPv6 address, or `localhost`; use a publicly routable host |
| Transport error | DNS resolution, the TLS handshake, or the connection failed, or the hostname resolves to a private address |

A private address written in the URL gives the second result, while one reached through a hostname gives the third.